Developers on Grace's team keep seeing a brief note from Claude on their pull requests explaining that nothing was reviewed and how to ask for it. Everyone learned the routine months ago, and they now find the notes to be clutter.

These notes are tip comments from Claude Code Review. A tip comment is a short comment that Claude posts on a pull request when no review starts, saying why and what to do next. One example is a repository set to Manual, where the tip explains how to request a review with a comment.

The setting that controls them is **Show tips on pull requests**, and it is on by default, which is why Grace's team gets the comments without having asked. Turning the setting off stops them. Changing Code Review's settings takes the Owner role or the Claude Ship Admin permission in the Claude organization.